`addTool`, `input` and `contentAsJson` carry class-based tool calling through the beta messages API of the Anthropic Java SDK. `MessageCreateParams.Builder.addTool(Class<T>)` puts a tool, defined as a Java class, into the request. `BetaToolUseBlock.input(Class<T>)` parses the JSON parameters of Claude's tool call into an instance of that class. `BetaToolResultBlockParam.Builder.contentAsJson(Object)` passes the tool's result back to Claude. With an application class `GetWeather` that has its own `execute()` method, the calls look like this:

```java
createParamsBuilder.addTool(GetWeather.class);

GetWeather tool = toolUseBlock.input(GetWeather.class);

BetaToolResultBlockParam.builder()
    .toolUseId(toolUseBlock.id())
    .contentAsJson(tool.execute())
    .build();
```